**The SDK `managedSettings` option for Claude Code**

`managedSettings` is an SDK option through which a host that embeds Claude Code supplies additional managed policy. That policy can include permission allow rules, which pre-approve specific actions. The administrator keeps a check on this: when the admin sets the `allowManaged*Only` locks, the embedding host can't supply those allow rules through the option.